**The fastest way to grow trust between people and agents**

Trust between human teammates and an AI agent grows quickest when the agent has checks it can apply itself. Each time the team hands over a task, it should also spell out the standard that counts as "passing," with no task left out. Claude Academy's course "Building effective human-agent teams" calls that standard a rubric and lists building such checks among the steps for the first two weeks.